**Q: When a required argument is left off a Claude Code slash command, the error should name that argument and show a working call, right?**

Yes, that matches the "helpful error messages" template in `documentation-patterns.md`, a reference of the command-development skill in the plugin-dev plugin (Anthropic's claude-plugins-official repository). The template tests `[ -z "$1" ]`, which catches an empty first argument. It then names the missing argument, prints a USAGE line and an EXAMPLE invocation, tells the user to try again and exits. Its sample command is `/validate`, which needs a file path:

```markdown
if [ -z "$1" ]; then
  ❌ ERROR: Missing required argument

  The 'file-path' argument is required.

  USAGE:
    /validate [file-path]

  EXAMPLE:
    /validate src/app.js

  Try again with a file path.

  Exit.
fi
```